Companies that run both general-purpose Claude API workloads and workloads involving protected health information (PHI) should set up two organizations, one for each kind of access. The split is needed because the organization is the unit at which Anthropic enforces HIPAA readiness, the arrangement that allows PHI processing under a signed Business Associate Agreement. A single organization is not the way to combine HIPAA-ready and general-purpose access.